**`addPlugins` in the TypeScript Agent SDK**

`addPlugins` is an option of `reloadPlugins()`, the method on the `Query` object that `query()` returns in the TypeScript Claude Agent SDK. It lists plugin directories to add to a session that is already running. Every entry is a `{ type: "local", path }` object, and its `path` must be absolute. The option requires TypeScript Agent SDK v0.3.301 or later. Below, `q` is the `Query` object.

```typescript
await q.reloadPlugins({
  addPlugins: [{ type: "local", path: "/home/user/plugins/another-plugin" }]
});
```